US-only inference does not control data storage. The setting, available on usage-based Claude Enterprise plans, concerns inference, which is the model processing that happens when Claude generates a response, and it keeps that processing on servers in the United States. Where the organization's data is stored is a separate matter from where inference runs, and the toggle has no authority over it.